**Q: What goes into the executive template in Anthropic's stakeholder-update skill, and how long should the result be?**

The executive template in this Product Management plugin skill has six parts. It opens with a Green, Yellow or Red status and a TL;DR, which is one sentence giving the most important thing to know. Progress follows, tied to goals or OKRs (objectives and key results). Risks come with mitigation plans, and next milestones come with dates. Each decision needed carries options, a recommendation and a need-by date:

```
Decisions needed:
- [Decision]: [Options with recommendation]. Need by [date].
```

On length, the skill gives two figures. Its workflow step for generating the update says to keep it under 300 words, while its tips for executive updates say under 200 words.